**Finding the values Claude extracted through a tool call**

After a Claude API request with an image and a custom tool, the extracted values sit inside one of the response's content blocks. The Claude Cookbook's Python vision-with-tools recipe first confirms that the response stopped for a tool call and keeps a fallback message for when none was made. It searches `response.content` by block type, using the final block as the default:

```python
if response.stop_reason == "tool_use":
    block = next(
        (b for b in response.content if b.type == "tool_use"), response.content[-1]
    )
    if block.type == "tool_use":
        print(block.name, block.input)
else:
    print("No tool was called. This shouldn't happen!")
```

The data is the `.input` of the `tool_use` block, and `.name` identifies the tool.